Picture a long-running agent whose eval scores fall below what the project requires. The team began on the latest Claude Opus model, the starting point for most Claude API workloads, and has already rerun the evals at higher effort without reaching the target. That outcome is the condition for changing models. The one to move to is Claude Fable 5.2, which is built for long-horizon agentic work and demanding reasoning.